An on-call engineer gets a report that a logistics agent seems stuck. He has a terminal, the session's id and an API key, and he would rather not write a client program to see what is going on.

One curl command is enough. Claude Managed Agents, a beta on the Claude API, has a Stream Events endpoint that returns a session's events as server-sent events. He sets `SESSION_ID` and `ANTHROPIC_API_KEY` in his shell and runs the documented call:

```bash
curl https://api.anthropic.com/v1/sessions/$SESSION_ID/events/stream \
    -H 'anthropic-version: 2026-10-21' \
    -H 'anthropic-beta: managed-agents-2026-04-01' \
    -H "Authorization: Bearer $ANTHROPIC_API_KEY"
```

The session id goes in the path. The three headers give the API version, the Managed Agents beta name and the key as a bearer token. This command is for the Claude API; Claude Platform on AWS and Google Cloud use other URLs and credentials.